**Q: Comparing roles in C#: what goes on the right-hand side of `message.Role.Value() == ...` with the Claude SDK v13?**

A `MessageParamRole` value, or a `BetaMessageParamRole` value when the message is a `BetaMessageParam`. Version 13 of the `Anthropic` package deleted the `Role` enums that v12 kept in `Anthropic.Models.Messages` and `Anthropic.Models.Beta.Messages`, so no `using` directive will bring them back. The `MessageParam` union still exposes a `Role` property for reading, and only the type it holds is different:

```csharp
// Before (v12)
if (message.Role.Value() == Role.Assistant) { }

// After (v13)
if (message.Role.Value() == MessageParamRole.Assistant) { }
```

When you build a message, you don't need either type: create the role's class, such as `UserMessageParam`, and delete the `Role` assignment.